When a web page was edited a few minutes ago and Claude in Claude Code still describes the earlier version, the cause is a reused copy. The WebFetch tool goes on using its copy of a page for 15 minutes, so a recent edit may not show up in Claude's reply. To make that period a different length, set `CLAUDE_CODE_WEBFETCH_CACHE_TTL_MS`.